Upload first, reference afterward: that is the pattern for using a stored file in messages on the Claude API, provided the file's type is a supported one. The same API handles download and has `expires_in_seconds` for expiration. A codebase that still contains `files-api-2025-04-14` has documented migration steps to follow. The feature that groups all of this is the Files API.